**Q: Is there a middle ground between no network and full internet? Our sandboxes on self-hosted Claude Managed Agents need just a couple of hosts.**

Yes. On Kubernetes, set `egress.mode: gateway` in `cma-values.yaml`. Sandbox pods then reach your servers, the dispatcher, and, through the egress gateway, the hosts that you list.

Treat every entry as a possible exit for data. Code in a sandbox can send data to any listed host that accepts uploads, a Git host being one example, so list only what the commands need. One host to omit on purpose is `api.anthropic.com`. Your server makes the model calls, so these sandboxes have no use for it, and code that carries a Developer API key of its own could send data out through it.